**Why another company's setup flow appears while configuring Claude SSO**

An administrator who starts configuring single sign-on (SSO) or provisioning features for Claude is led through a setup flow run by an outside provider. That is expected: Anthropic relies on WorkOS for both domain verification and SSO setup, and more information appears in Anthropic's Subprocessor List. For the same reason, the place to look up your company's Identity Provider is the Integration documentation published by WorkOS (workos.com/docs/integrations).